Where can an application receive event notifications about its agents without polling? Two platforms offer them: Claude Platform on AWS and the Claude API. On both, the capability is in beta and extends to all models, so neither platform is ahead of the other in release status or model coverage. The notifications are Claude Managed Agents webhooks, and the API that supports them is the Managed Agents API.